**Fetching metadata for a known set of file IDs in one request**

*My database stores about 60 Claude API file IDs. I'd rather not page through everything just to find those. Can I filter?*

You can. The List Files endpoint (`GET /v1/files`) has an optional `ids[]` query parameter, an array of strings, that narrows the results to files whose `id` appears in your list. It takes up to 100 entries, counted after duplicates are removed, so your 60 fit in one call.

Two rules come with it. First, `ids[]` is mutually exclusive with both `page` and `limit`, so leave those out. Second, a filtered request always yields one page, and `next_page` is null. For more than 100 distinct IDs, split them across several requests.